**To save time, can I compare effort levels inside one long Claude API session, just switching the value every few turns?**

Give each level its own session instead. Changing top-level effort (`output_config.effort` on the request) partway through a session invalidates the prompt cache, the stored prefix that later requests would otherwise read back. The requests after the switch lose those cache reads, so the cost you record reflects the invalidation as well as the effort level, and the comparison is distorted.

For an effort sweep, where the goal is to measure cost and pass rate at each setting, pick one level, hold it for the whole session, and start a separate session for the next level.